`SKILL.md` is the file that each skill in a plugin's `skills/` directory needs, and it belongs in a subdirectory of its own, as in `skills/my-skill/SKILL.md`. When a plugin's skills don't appear in a Claude Agent SDK session, verify this layout for every skill. Plugins can also hold skills as flat Markdown files in `commands/`, which Claude Code supports, though new plugins should use `skills/`.